If Claude and Claude Code usage halts for a team on a self-serve Claude Enterprise plan, one cause is an empty prepaid balance. Usage resumes once someone buys more, and that person must be a Primary Owner, an Owner, or hold a custom role whose Billing permission is "Can manage". The balance consists of usage credits, bought in advance and shared by every member of the organization. Enterprise plans purchased through AWS Marketplace don't use upfront credits.